A visual-effects studio runs its render-scheduling agent on Claude Managed Agents with self-hosted sandboxes next to its render farm. The agent should remember which scenes tend to fail, and an engineer wonders how those saved notes reach machines that the studio operates itself.

Memory stores (beta), collections of text documents that persist across sessions, work here through copying. On a self-hosted sandbox the store's directory is not a live mount. The studio's environment worker downloads every attached store into the sandbox before the agent's tools run, then keeps that local copy in sync with the store.

The platform matters before committing to this design. On Claude Platform on AWS, sessions on self-hosted environments can't attach memory stores. On Claude Models on Google Cloud (Anthropic managed), memory stores aren't supported for self-hosted sessions either. A studio on one of those two platforms can't combine self-hosting with this feature.